# Architecture decision record: where a platform's own Claude usage lives

**Context.** We serve end customers through Claude Platform on AWS, have Legacy ZDR, and intend to offer zero data retention (ZDR) to those who are eligible. We also call Claude for our own purposes, and we plan to adopt Enterprise Frontier Safeguards.

**Options.**

- *A third workspace.* On Claude Platform on AWS, as on the Claude API and Claude Models on Google Cloud (Anthropic managed), eligible and ineligible end customers each get a workspace, and a platform's own usage normally takes a third.
- *A separate organization.* This replaces the third workspace for companies that plan to adopt Enterprise Frontier Safeguards, so that their traffic moves only once.

**Decision.** Our own usage goes in a separate organization. End-customer traffic stays in two workspaces in the serving organization.

**Consequences.**

1. We don't create the organization yet. A new one might start without Legacy ZDR, so we plan its setup with our Anthropic account team first.
2. We also contact that team before accepting the Platform Zero Data Retention terms, a step that applies on any cloud platform because they might need to set up access. We neither rely on ZDR nor move eligible traffic until they confirm it is on. (On Amazon Bedrock, an opt-in at AWS might follow acceptance as well.)
3. With Legacy ZDR, acceptance in the Verification Portal gives workspaces ZDR access to the covered models. Once on, it spans all workspaces in the serving organization that lack 30-day retention, the Default Workspace among them. The workspace for ineligible end customers therefore has to be ready before their requests reach those models.